# How to page through the Claude Enterprise cost report and get stable numbers

These steps apply to the legacy endpoint `GET /v1/organizations/analytics/cost_report`, available on a Claude Enterprise plan with an API key that has the `read:analytics` scope. For a new integration, use `GET /v1/organizations/analytics/cost`.

1. **Request the first page.** The `anthropic-version` header shown here is optional.

```bash
curl -G https://api.anthropic.com/v1/organizations/analytics/cost_report \
    -H 'anthropic-version: 2026-10-21' \
    -H "Authorization: Bearer $ANTHROPIC_API_KEY" \
    -d 'starting_at=2026-09-01T00:00:00Z'
```

The reply contains `data` (the time buckets), `data_refreshed_at`, `has_more`, `next_page` and `organization_id`.

2. **Read the watermark.** `data_refreshed_at` marks the newest data refresh that the request reads, and buckets later than it are incomplete. The value is determined when the first page is served, and later pages repeat it unless the first page returned null. A null means that no export covers any part of the range yet, and every bucket's `results` list is empty in that case. Set `ending_at` to the watermark or earlier when you want stable results.

3. **Follow the cursor.** While `has_more` is true, send `next_page` back as the `page` parameter and leave every other parameter as it was. Once `has_more` is false, `next_page` is null.

4. **Handle HTTP 410.** A refresh of the underlying data can expire a cursor. The request then returns 410, and you have to begin again from the first page.

5. **Plan a later re-read.** Refreshes typically happen every 4 hours. Late events and reconciliation can revise values until about 7 days after the end of the calendar month in which the usage falls. Cost for October 1, for instance, can move until about November 7.